Marta maintains an automation script that calls a tool on a Model Context Protocol (MCP) server by name. She is tempted to hard-code extra headers that she once saw in a log, since the script has never fetched the tool's definition.

Guessing is not the intended route. SEP-2243 (created 2026-02-04, Final) ties these headers to the tool's `inputSchema`, where a server marks parameters with `x-mcp-header` so that Streamable HTTP clients mirror them as `Mcp-Param-*` headers. Clients MUST build those headers from the most recently obtained `inputSchema` for the tool. A client that has never obtained it SHOULD send the request without any `Mcp-Param-*` headers.

Marta's script should therefore send its `tools/call` with only the standard `Mcp-Method` and `Mcp-Name` headers. If the server rejects it for missing parameter headers, the script SHOULD call `tools/list` and retry. The current MCP specification supersedes the SEP wherever they differ.